`client_request_id` is a UUID that Claude Code generates itself and sends as the `x-client-request-id` request header. It is exported on the `api_request` and `api_error` OpenTelemetry events for first-party API connections, where it pairs a request with its response. Unlike the server-assigned `request_id`, it stays available for failures such as timeouts that produced no server ID. It is absent on third-party provider backends, on some background requests, and on retries through the non-streaming fallback.